Bug reports from a solar installer's field app were supposed to become tickets automatically. After the team connected more external services, some attempts ended in an error saying the tool could not be found.

The cause is a line in their Agent Skill, the `SKILL.md` instructions Claude follows for triage:

```markdown
Use the create_issue tool to create issues.
```

`create_issue` belongs to an MCP (Model Context Protocol) server, but the line never says which one. Without the server prefix, Claude might fail to locate the tool, and the risk is greatest when multiple MCP servers are available. The failure is a possibility and not a certainty, so a bare name that worked in one trial remains unsafe.

The repair is a fully qualified tool name in the form `ServerName:tool_name`:

```markdown
Use the GitHub:create_issue tool to create issues.
```

The team should give every MCP tool mentioned in the Skill the same treatment.